`os.path.basename()` is the Python call to apply to every filename before saving a file downloaded from the Claude API's code execution tool, the sandbox where Claude runs code; `path.basename()` does the job in TypeScript. Sanitizing this way prevents path traversal attacks, in which a filename points outside the intended folder. A second rule goes with it: write the files to a dedicated output directory.

```python
import os

safe_name = os.path.basename(filename)
target = os.path.join("outputs", safe_name)
```